**Q: Does it matter whether the per-request details go before or after the long static instructions when I use caching with Claude? Same tokens either way, no?**

Position matters a great deal. Prompt caching in the Claude API is a prefix match: the cached content is reused only while the start of the request is unchanged. An edit of any size, even a single byte, invalidates everything that follows it in the prefix. Volatile content, meaning text that differs per request, therefore invalidates the long instructions if it sits ahead of them.

Three things deserve attention: where volatile content is placed, a frozen system prompt, and a deterministic tool order. Typical silent invalidators in Python code include `datetime.now()` or a UUID in the system prompt, unsorted `json.dumps()`, and a varying tool set. If `response.usage.cache_read_input_tokens` stays at zero across repeated identical-prefix requests, look for one of those.